**Comparison: Delivery Hero's two planned lines of Claude work**

Delivery Hero, which connects customers with restaurants, grocery stores and shops in about 65 countries, described two forward-looking efforts in its Claude customer story. One extended Herogen, an autonomous agent that turns Jira tasks into pull requests (proposed code changes for review). The other, described as going beyond Herogen, was a tool stack based on Claude.

| | Herogen roadmap | Claude-based tool stack |
|---|---|---|
| Status | Planned additions to an agent already in use | To be provided by a dedicated team that Rodrigue Schäfer, Vice President of Platform, was building |
| Focus | What the agent can do and how engineers work with it | Tailoring to Delivery Hero's internal infrastructure |
| Named elements | Coordinating changes across multiple connected services; Slack integration for human handoffs; letting engineers call Herogen into existing pull requests | Built-in context for connecting to the company's payment APIs, order APIs and proprietary infrastructure definitions |

Two of the three Herogen items concern contact between the agent and people: handing work to a human through Slack, and bringing the agent into a pull request that is already open. The third widens the scope of a change to several connected services. The tool stack's named elements, by contrast, all concern knowledge of Delivery Hero's own systems.

Delivery Hero's stated goal was to deploy Claude to approximately 50% of its over 4,000 engineers. A different figure described Herogen specifically: only about 15% of the company's engineers were using that agent so far.